**Can you write the first words of Claude's reply for it?**

Not on Claude 4.6 and later models or Claude Mythos Preview. Ending a conversation with a partly written assistant message, such as `Here is the requested summary:\n`, so that Claude completes it makes the Claude API respond with a 400 error on those models. The restriction concerns the last assistant turn, and earlier Claude models continue to allow the pattern. This technique of handing Claude a partial message to continue is called a prefilled response, or prefill.